# How to carry a budgeted Messages API prototype over to Managed Agents

The Python prototype below calls Claude Sonnet 4.6 on the Claude API with extended thinking, which gives Claude a token budget to reason against before answering.

```python
import anthropic

client = anthropic.Anthropic()

response = client.messages.create(
    model="claude-sonnet-4-6",
    max_tokens=16000,
    thinking={"type": "enabled", "budget_tokens": 10000},
    messages=[{"role": "user", "content": "Plan a three-day test schedule."}],
)
```

These steps apply when the same work is rebuilt as an agent in Claude Managed Agents.

1. **Check the status of the starting code.** On the Claude API's Messages API, extended thinking is deprecated for Claude Sonnet 4.6, as it is for Claude Opus 4.6. This `thinking` setting was due for migration whether or not the work moved.
2. **Leave the budget behind.** The 10,000-token value has nowhere to go, because Managed Agents doesn't offer extended thinking with a developer-set `budget_tokens`.
3. **Find out which thinking mode the agent's model gets.** Claude Sonnet 4.6 is newer than Claude 4.5, so Managed Agents runs it with adaptive thinking, the mode it uses for all models past that generation.
4. **Don't pick an older model to recover the budget.** With a Claude 4.5 model, such as Claude Haiku 4.5, Managed Agents does enable manual (budget-based) thinking on its own, but it fixes the budget and you can't alter it.
5. **Set effort on the agent's model.** Effort is the control that Managed Agents gives you in place of a budget.

For calls that remain on the Messages API, migrating away from extended thinking means removing the budget, setting the type to `"adaptive"` and picking an effort level.